**What do people put in the `description` field for agents in a Managed Agents multiagent setup? Mine just repeats the name.**

State the agent's role and how to use it. The research example for Claude Managed Agents (beta) does this for both the low-cost worker and the lead that delegates to it, through the `description` argument of `client.beta.agents.create(...)` in Python:

```python
# Web researcher (worker)
description="Fast, low-cost, read-only researcher. Give it one well-scoped question; it searches, reads, and reports findings with sources."

# Research lead
description="Plans and synthesizes research. A copy can be spawned to own one large sub-analysis."
```

The worker's text covers what it is, the input it should get (one well-scoped question) and what it returns. The lead's text names its job and says what a copy is for, since the lead's roster includes `{"type": "self"}`, the entry that permits such copies.